**When the second assessment disagrees with the first**

Kenji must sign off on a fresh privacy write-up for a feature that was assessed before and has since switched vendors. He needs to see what differs from the earlier version.

The `pia-generation` skill in the privacy-legal plugin of Anthropic's anthropics/claude-for-legal repository requires a superseding Privacy Impact Assessment (PIA) to reconcile with its predecessor, using this wording:

> "This PIA supersedes the [date] PIA because [reason — scope change, new data category, vendor change, regulatory change]. Conclusions carried over: [X]. Conclusions revised: [Y, because Z]."

For Kenji, the stated reason would be the vendor change, followed by what stayed and what was revised and why. The skill's rationale is that a PIA which silently reaches different conclusions than a prior one on the same activity is a contradiction a reviewing attorney cannot see.